Farid maintains an internal assistant built on the Claude API. Over one afternoon he wired in a new tool, a product catalog and an external server, and only then tested it. The answers were wrong, and he could not tell which addition had caused the problem.

Claude Academy's course "Building with the Claude API" recommends a habit that addresses this. Every time a new layer goes into an API project, whether a tool, a data source or a Model Context Protocol (MCP) server, the developer asks the running system one question whose answer is already known, before building the next layer. Farid would add the tool and test it, then add the catalog and ask about an item he knows, then add the server and test again. The reasoning is that a verified baseline is the only baseline one can debug against.